**Name is taken** is the blocking finding that Claude plugin directory validation gives when another organization's plugin already uses the name being submitted. A name that differs only in capitalization or punctuation counts as the same name, so such changes don't get around the block. A name that is merely a look-alike is held for a reviewer instead, under **Name may be confused with an existing listing**. The plugin can be submitted, and an Anthropic reviewer reads the version before it can go live.